**Q: What happens in the anthropics/skills pdf skill if Claude gets a field ID wrong while filling a form? Does anything catch it?**

The fill script checks for that. For a PDF with fillable fields, Claude creates the completed document with this command, run from the directory containing the skill's FORMS.md:

```
python scripts/fill_fillable_fields.py <input pdf> <field_values.json> <output pdf>
```

Here `field_values.json` is the file listing the value to enter for each field. Besides creating the filled-in PDF, the script verifies that the supplied field IDs and values are valid. If it prints error messages, the skill tells Claude to correct the affected fields and try again.